A tool such as `get_user_data` is in the catalog, yet Claude's regex search through the Claude API's tool search tool doesn't return it. The cause is that the pattern matches none of the searched text, which spans the tool name, the description, the argument names and the argument descriptions. Casing isn't responsible, because the search ignores it. After reviewing those fields, reproduce the match in Python, substituting the real pattern and text into `import re; re.search(r"your_pattern", "tool_name", re.IGNORECASE)`.